**`auto mode's server-side safety check` warning**

A `[runner:warn]` line containing `auto mode's server-side safety check` in a Claude Code self-hosted runner's log means that a model request asking for the server-side review failed or came back without it. The line prints advice, which you should follow. Search for it in the log since the runner last started when a test session produced no `auto mode server check` line. That test needs v2.1.341 or later on the runner and in the session. Self-hosted environments are in public beta on Team and Enterprise plans.